Building a proposal, saving a model, saving a standalone portfolio and altering something meant for a client all sit outside this review's scope, and Claude is instructed not to offer the proposal, the model save or the alteration. Just two saves are allowed, each needing the advisor's agreement first: a portfolio built in Step 2b so the analytics have something to read, and a proposed book saved in Step 4b if the advisor requests the comparison. That limit on writes is part of portfolio-rebalance-review, a skill in the Claude for Financial Advisors plugin from Anthropic.